**Can I pull files from one of our repos into a Claude Desktop project, and how would I refresh them?**

Yes, in Claude Desktop 20.12914.0 or later on third-party inference, unless your admin has set `projectCoordinatorEnabled` to `true`. Claude Desktop uses your sign-in to the local GitHub connector, the GitHub server built into the app, to copy the files into the project's folder on your device. When the repository changes, use **Sync now** to get the newer versions. If the option isn't available, check the app version and ask your admin about that setting. Admins can also turn the feature off by blocking the `get_file_contents` tool.